**What a user needs to log TRES plugin feedback**

A TRES API token is enough to submit feedback about the TRES Finance plugin for Claude Code, and no additional setup is involved. Once the user has been guided through the feedback, it is saved with `save_ai_conversation_feedback`, a tool of the TRES MCP. The skill that gathers the feedback and makes that call is `tres-request-skill-update`.